List Bundle Domains is a beta endpoint in the organization part of the Claude API, and it belongs to Claude Tag. Given one Bundle, identified by an ID that starts with `capp_`, it lists the hosts that the Bundle allows or blocks. The entries, called Bundle Domains, come back newest first, ordered by their `created_at` timestamp, so the most recently created one appears at the top of the first page.